An engineering manager dreads the weekly email from security. It lists flaws in his team's applications, and each line means someone has to trace the dependencies, work out a safe change and write it. He wonders what his engineers would get instead if the company adopted Kai, the autonomous defense platform that uses Claude as its analysis layer.

Damiano Bolzoni, co-founder and CTO of Kai, described the difference in Anthropic's customer case study. "Engineers do not receive a vulnerability report and a problem to solve," he said. For application security (AppSec) findings, engineers receive commit-ready fixes with the dependency analysis already done. By Bolzoni's account, what remained for people was "the work that actually requires human judgment." His statement about commit-ready fixes refers to AppSec findings specifically.